When a colleague asks for a live session on getting going with Claude Code, the first thing to send is the Quickstart link, ahead of any calendar invitation. One-on-one time is kept for people who are truly stuck, and in some weeks there may be none at all. The Claude Code champion kit gives this rule to champions, the engineers who drive adoption on their teams, under the activity it calls optional pairing or walkthroughs.